Users who keep their files in Egnyte and want Claude to search and analyze that content securely can find an integration for it in the Claude marketplace. The entry is named Egnyte, and its address is claude.com/marketplace/plugins/egnyte. It describes an MCP server for Egnyte and lists the tools that the server provides to AI agents.